Jun has two ideas for a weekend of open source contribution around interactive interfaces in the Model Context Protocol (MCP). One is letting an embedded interface offer tools of its own. The other is supporting a client that cannot render HTML. He wants to know how mature each topic is.

Both belong to MCP Apps, the official extension for interactive user interfaces over MCP. The MCP Apps Working Group charter (initial version 2026-05-21) lists experimenting with the app tools interaction model, the WebMCP approach, as In Progress, championed by Olivier Chafik (@ochafik). Addressing dynamic resource content and non-HTML hosts is only at Draft status, championed by Liad Yosef (@liady) and Ido Salomon (@idosal). Neither has a target date. Jun should treat the first as an active experiment and the second as a draft, and read the modelcontextprotocol/ext-apps issue tracker on GitHub before choosing.